**Different Haiku versions for the same quick task**

Owen runs a small web shop and uses Claude Code on the Anthropic API for simple chores such as renaming files and tidying text. He selects the fast model with `/model haiku` and sees Haiku 5.5 in `/status`. A friend who works on Amazon Bedrock types the same command and sees Haiku 4.5.

Both results are correct. The `haiku` alias is a short name for the fast and efficient Haiku model, and the version depends on the Claude Code release and the provider. In v2.1.293, `haiku` changed to resolve to Haiku 5.5 on the Anthropic API. In versions before v2.1.154 it resolved to Haiku 4.5 on every provider, and on Amazon Bedrock it resolves to Haiku 4.5.

If Owen installs Claude Code on another machine and wants Haiku 5.5 from the alias, that machine needs v2.1.293 or later and the Anthropic API.